A franchise operator's tooling deletes obsolete training projects from several Claude organizations. Its error handler switches on `error.details.error_code`, but one 403 from the Compliance API arrives with no code and lands in the "unknown failure" log. The message starts like this:

```text
Your API key can delete this kind of
```

For a project in the new projects experience, both the project delete and the file delete can return this 403 without an error code. It means that the key can delete only in its own organization, and that organization does not hold the project. With no code available, the handler has to recognize the response by the start of its message.

The fix is to resend the request with a key that covers only the project's organization.